**The four-step renewal procedure for your own MCP tunnel certificate**

Renewal replaces a self-issued server certificate on a Claude Enterprise MCP tunnel, either ahead of its expiry date or to add a hostname.

1. Issue a new `tls.crt` and `tls.key` from your CA that meet the server certificate requirements.
2. Check the certificate, and go on only if it passes.
3. Write both files to each install.
4. Confirm that the proxy loaded the certificate.

The proxy picks up the new certificate with no restart.